**What goes in the `{destination_id}` part of the URL?**

*First time using the Claude API's organization endpoints. I want the workspaces for a telemetry destination, and the URL has a placeholder. Do I put the destination's name there, or a workspace ID?*

Neither. In the List Telemetry Destination Workspaces endpoint, a beta organization endpoint of the Claude API, `destination_id` is a string path parameter that holds the ID of the telemetry destination itself. Those IDs have the form `tdst_...`, so the value you need starts with `tdst_`. It replaces the placeholder in this path:

```
GET /v1/organizations/telemetry_destinations/{destination_id}/workspaces
```

Workspace IDs are what comes back: each entry in the response's `data` array names its workspace in `workspace_id`.